**I'm new to this. My Cloud Run service account also gets identity tokens for other services. How do I stop those from being exchanged for Claude API access?**

Pin the audience. When a workload asks the Google metadata server for an identity token, it names an `audience`, which appears in the token as `aud`. In Anthropic's Workload Identity Federation, set `audience` in the federation rule's `match` block to exactly that requested value, and the rule rejects tokens issued for other consumers. Suppose the workload makes this request:

```text
GET http://metadata.google.internal/computeMetadata/v1/instance/service-accounts/default/identity?audience=https://api.anthropic.com&format=full
Metadata-Flavor: Google
```

The rule's `match` block should then contain `"audience": "https://api.anthropic.com"`, together with the exact `claims.sub` and `claims.email` of your service account.